A settings screen in a resume-polishing app lets customers pick a Claude model from a dropdown. The developer wants a small badge beside each model for which the SDK can automatically try a backup when a request is declined, and needs to know which entries earn it.

That behavior is client-side fallback, beta middleware in the Claude SDKs for the Messages API. Twelve models support it:

| Family | Models |
| --- | --- |
| Fable | `claude-fable-5-2`, `claude-fable-5-1`, `claude-fable-5` |
| Mythos | `claude-mythos-5-2`, `claude-mythos-5-1`, `claude-mythos-5` |
| Opus | `claude-opus-5-6`, `claude-opus-5-5`, `claude-opus-5` |
| Sonnet | `claude-sonnet-5-6`, `claude-sonnet-5-5` |
| Haiku | `claude-haiku-5-5` |

The badge goes on dropdown entries whose IDs appear in this table. Where server-side fallback is available for the app's model and platform, that option is preferred, as it uses one request instead of two.